Requests to the Claude API can arrive with no earlier reasoning in them even when the application looks active. An opening request has no history to replay. A short turn may have been answered with no thinking block, which adaptive-thinking models can do. Code that removes thinking blocks before sending also leaves none. In each of these three cases there is nothing to verify, so the request cannot show a break in preserved thinking, the check that binds each block's `signature` to its conversation.